**Taking over someone else's agent: a first-morning runbook**

A colleague has moved teams and left behind an agent on Claude Managed Agents (beta), the Anthropic-hosted surface for server-managed stateful agents. You have its ID and a repository. One way to learn how its settings compare with the guide "Secure your Managed Agents deployment" is the `managed-agents-secure` subcommand of the `claude-api` skill that ships inside Claude Code.

**1. Bring Claude Code up to date.** The subcommand needs a current version:

```bash
claude update
```

**2. Set up the `ant` CLI.** The skill reads the agent through this command-line tool. Configure it for the workspace that owns the inherited agent, following the CLI quickstart, before you go further.

**3. Pick the folder with care.** The skill searches the files of the current folder for text that looks like a secret key. If the old repository is what you want searched, start Claude Code there. Matches are reported as file names only. When you do not want the search, say so and the skill skips it.

**4. Invoke the subcommand**, replacing the placeholder with the real ID:

```text
/claude-api managed-agents-secure <agent-id>
```

Leaving the ID off is harmless, since the skill then asks for it.

**5. Know what gets read.** The skill fetches the security guide first. It then reads the agent, the agent's recent sessions, its scheduled deployments, and the environments and vaults that they use. Only recent sessions are included, so do not treat the result as a review of the agent's full history.